Get Spend Limit Increase Request is a beta organization endpoint of the Claude API. It retrieves one spend limit increase request, identified by the ID placed at the end of the URL. The HTTP method is `GET`, and the route is:

```
GET /v1/organizations/spend_limit_increase_requests/{spend_limit_increase_request_id}
```

Each call fetches the single request whose ID replaces `{spend_limit_increase_request_id}`. The full URL starts with the host `https://api.anthropic.com`.